Tomás is designing a database table for a logistics firm. It has to record where in Slack each of the firm's Claude Tag Bundles is in use. His first draft has one row per Bundle and a single column named "channel".

The beta Claude Tag API, part of the Claude API, models this relationship as a Bundle Target. Each Bundle Target stands for one Bundle attached to one place, and that place is either one Slack channel or one Slack workspace. A single "channel" column would therefore miss workspace attachments.

A table with one row per Bundle Target, keyed on its `btgt_` identifier, matches the API better. Tomás should also leave the kind of target open-ended instead of limiting it to two values, because more types of target can be added.